A technical writer opens Claude Code and notices two entries that seem to do the same job: `my-plugin:pdf` and `docs:pdf`. She asks the vendor's developer, Tomás, which one is real.

Tomás had copied his `pdf` skill into two places to be safe. One copy is in his Claude Code plugin, `my-plugin`. The other is served by his Model Context Protocol (MCP) server, which users add under the name `docs`. A skill published in both places can appear twice, and both users and Claude can see the two names.

The fix is to give each skill a single home, either the plugin or the MCP server. If the `pdf` skill is the same for every user, Tomás keeps it in the plugin. If its content depends on the user's account with his service, he serves it from the server and removes the plugin copy.